# Code review: adding CLAUDE.md to a Next.js repository

**Change under review:** a new `CLAUDE.md` in the project's root directory. This is the Markdown file that gives Claude Code persistent memory about the project.

```markdown
# Project

This is a Next.js 15 app using the App Router, Tailwind, and Drizzle ORM.

# Commands
- Dev server: `pnpm dev`
- Run tests: `pnpm test`
- Lint: `pnpm lint`

# Code Style
- Use 2-space indentation
- Prefer named exports
- All API routes go in app/api/
- Use server actions instead of API routes where possible
```

**On committing it.** Approved. The author asked whether this file should stay local. A project-level CLAUDE.md is shared with the team, and it should be in version control so that everyone benefits from it.

**On structure.** The three sections for the project, its commands and its code style match the typical layout of a CLAUDE.md for Claude Code.

**On length.** The author generated a first draft with Claude Code's `/init` command and then removed lines. That is the right approach: any line you would not bother telling a new teammate can be cut.

**Requested change: point to the existing docs.** The repository has a README that Claude should be able to consult. CLAUDE.md references project documentation with the @ symbol followed by the file path. Please add:

```markdown
## README.md

Please read if you need more info: @README.md
```

**Requested check before merging.** Add one correction that you find yourself repeating to Claude. Then open a new Claude Code session, ask for something that the correction covers and report whether Claude followed it.